After weeks in one running conversation, a property-management agent that defines new tools for every building it takes on starts getting 400 errors. `error.details.error_code` is `available_tools_limit_exceeded`.

This code belongs to the Messages API beta for defining tools in a message (header `inline-tools-2026-09-15`). Exceeding any one of four limits produces it:

- Deferred tools available after any message number more than 10,000.
- Tools defined after the first user message, and available after any message, number more than 10,000.
- Definitions sent after the first user message that remain available after any message add up to more than 4 MB (4,194,304 bytes).
- The rendered tool text exceeds 4 MB (4,194,304 bytes).

The first three limits measure what is available, so the developer withdraws tools for finished buildings with `tool_removal` blocks. Both the tool count and the byte total need checking, since either can trigger the error.